**Same nightly job, very different bills**

Tomás handles finance for a small translation agency. The developer's nightly job sent similar work to the Claude Batch API on Monday and Tuesday, but Tuesday cost about three times as much, and he suspects a bug.

One ordinary explanation is prompt caching, which lets requests reuse a shared prefix such as the system prompt. Inside a batch, cache hits are best effort because the requests run concurrently: later requests may read the cached prefix, or most may write it again. The Claude Cookbook guide "Cost Optimization on the Claude API" (August 2026) recorded this with Sonnet at medium effort and an explicit `"cache_control": {"type": "ephemeral"}` breakpoint on the system block. One ten-request trial read the shared prefix and cost $0.0060 per task; another mostly rewrote it and cost $0.0194 per task. Tomás should budget from several runs, since a single one can mislead.